To add a subagent (a specialized Claude instance with its own context window and tool access) to a project, a developer creates one Markdown file for that agent, for example `code-reviewer.md`, `security-reviewer.md` or `test-writer.md`. The claude-automation-recommender skill, from Anthropic's claude-code-setup plugin, gives the location for these files in its `subagent-templates.md` reference: an `agents` folder inside `.claude`, written as a path this way:

```
.claude/agents/
```